# Worked example: turning off extended thinking for Opus 5 in Claude Desktop

Marco runs simple edits with Opus 5 in local sessions in the Code tab of Claude Desktop. Extended thinking, which is enabled by default, improves performance on complex reasoning but uses extra tokens, and he wants it off.

**Choosing where to set the variable.** `MAX_THINKING_TOKENS` can go in a saved local environment or in the local environment editor. Marco picks the editor. His environment selector is under the prompt box, so he hovers over the first entry under **Local**, his own computer, and clicks the gear icon that appears. He avoids the gear on a saved environment, which isn't the route to this editor. Had no gear appeared, the editor would have been unavailable and he would have used a saved local environment. In the layout with the selector above the prompt box, he would hover over **Local** and click its gear.

**Entering the value.** The editor takes one `KEY=value` pair per line:

```
MAX_THINKING_TOKENS=0
```

He clicks **Save changes**. The value is stored encrypted on his machine and goes to local sessions. Two limits apply to anything saved here: Desktop's own value for a variable it sets can replace his, and dev servers get the variables only after Desktop restarts.

**The Opus 5 step.** A value of `0` turns thinking off on the Anthropic API for models that allow it, and Opus 5 adds a condition: effort must be `high` or lower, selected before the session starts. Marco's open session began at a higher level, so he opens the model picker, chooses `high` under **Effort** (its location in the current layout), and starts a new session.